PaidSync.ai's Google Ads and Meta Ads Skills plugin for Claude has two ways of working. The skills can read exports that the user supplies, or they can operate live through the PaidSync connector bundled with the plugin, which connects to mcp.paidsync.ai. According to the plugin's Claude marketplace listing, the skills ask for the user's approval before any change is made.